The Claude commerce agent blueprint from Anthropic includes a setup flow that walks a team through three questions: where the agents run, which systems they connect to, and which workflows the team wants to change. Adopting every skill is not required. A team can start with the skills that match its surface and leave the rest.